**Running Claude Code Desktop sessions inside WSL 2**

WSL 2 (Windows Subsystem for Linux, version 2) runs Linux distributions such as Ubuntu on a Windows machine. On Windows, the Code tab of Claude Code Desktop can place a session inside one of these distributions instead of running it on Windows itself. In such a WSL session, the Claude Code process, the tools it calls, and git all execute within the distribution. They use its Linux toolchain and native Linux paths, which is the same environment the project targets.

The location of the repository is the reason to choose this mode. When the code is stored in the distribution's filesystem, reaching it from Windows means going through a network filesystem. That route is slow, and it breaks file watching. A session that runs inside the distribution avoids both problems.

Three prerequisites apply:

1. The machine runs Windows 10 or 11 with WSL 2. WSL 1 isn't supported.
2. At least one distribution is installed, for example Ubuntu.
3. `git` is installed inside that distribution.

The third prerequisite connects to how several Desktop features behave in this mode. Parallel sessions, side chats, visual diff review, branch and pull request status, and worktrees all work in a WSL session, and they are backed by the git and toolchain inside the distribution. A developer who reviews a visual diff or creates a worktree in an Ubuntu session is therefore relying on the `git` installed in Ubuntu.